Out of date by month three: that was the fate of a six-month roadmap written under the old norm of spending a lot of time pre-planning because coding time was expensive. So much had changed because of Claude Code that the plan expired halfway through. The roadmap belonged to the Claude Code team and dated from when Fiona Fung first joined, as she recounted at Code w/ Claude SF 2026.